**Session deletion sorts files by origin**

Deleting a Claude Managed Agents (beta) session affects files according to where they came from. Files uploaded through the Files API are unaffected. Files that the session itself produced are scoped to it and are permanently deleted along with its filesystem, so anything worth keeping must be downloaded first. Memory stores, vaults, skills, environments and agents are independent resources that the deletion doesn't touch.